**Request review: improving an email draft in Claude for iOS**

A user of the Claude iOS app typed this request:

> "Look at my manager's last email and answer it."

**Problem 1: it assumes inbox access.** Claude for iOS does not read existing emails or messages. It only creates new content, so the facts the reply depends on need to be in the request itself.

**Problem 2: it is vague.** The best results come from saying specifically what you want and including relevant details such as dates, times and locations. No special syntax is needed, because Claude understands natural language and requests can be conversational.

**Revised request:**

> "Draft an email to my manager explaining that I'll be late to tomorrow's 9 AM meeting due to a doctor's appointment."

**What happens next.** Claude prepares the email and shows a preview card. Tapping the card opens the Mail app with the content pre-filled; other email platforms such as Gmail or Outlook work too. No permission prompt is expected, since drafting messages and emails relies on the device's built-in sharing system and needs no permissions. Drafting is supported on all Claude plans.

**Before sending.** Review the draft. iOS apps may format content slightly differently than Claude does, and some features may vary based on the iOS version. Anything that looks off can be edited in the destination app, and the user then sends the email as usual. The same habit of reviewing applies before saving other content, such as a calendar event.